Developers building structured outputs on Claude Fable 5.2, Claude Mythos Preview or another model numbered 5.5 or lower should know that two pieces of Claude API guidance were written for later models alone. One is the note about citations with web search, which appears on the "Structured outputs" page. The other is the whole page titled "Streaming structured outputs".